An architecture firm has a lead agent that drafts proposals and hands cost estimates to a subagent. Two teams each wrote a skill for their own agent, and both called it `format-report`, though one lays out proposals and the other lays out spreadsheets. This worked on 0.18.0. After the upgrade, no session can be created.

Self-hosted Claude Managed Agents 0.20.0 requires skill names to be unique across an agent and its subagents. When two different skills in that group share the same `name`, session creation fails.

There are two remedies. If one skill is no longer needed, remove it. If both are needed, rename one, for example by changing the estimator's skill to `format-estimate`. The firm can avoid the failure entirely by comparing the `name` of every skill on each agent and its subagents before the maintenance window for the upgrade.